**We already sized our prompts and estimated costs for Claude Fable 5.1. Now that our organization has been verified for Claude Mythos 5.1, do I have to redo the spreadsheet?**

Your numbers carry over. Claude Mythos 5.1 is the same model as Claude Fable 5.1, offered under a different name to organizations verified through Anthropic's verification programs. Specifications and pricing are identical between the two.

That means the limits you planned around still apply: a context window of 1M tokens and a maximum output of 128K tokens. The base rates match as well, at $10 per million tokens (MTok) of input and $50 per MTok of output. What sets Claude Mythos 5.1 apart is the verification requirement and its own model ID, `claude-mythos-5-1` on the Claude API.